**A new employee is in our directory but doesn't show up in our Claude for Government organization at all. Could seats be the cause?**

Yes, that is one possible cause. In Claude for Government, when someone new from your directory gets no seat because a seat tier is full, that person isn't added to the organization yet. This differs from other users without a seat, who are in the organization as **Unassigned**. To check, open the Seats page and compare **Assigned** with **Limit** for the tier the employee should receive: the tier one of their directory groups is mapped to, or otherwise the tier marked **New members start here**. Free seats on a different tier don't help, because a full mapped or marked tier means no seat.